Lena runs IT for an architecture studio without device management. Staff imported a small JSON file that points Claude Desktop at her bootstrap server, the HTTPS endpoint that returns each person's configuration. She added a credential helper to the response, and colleagues now ask why the app wants their approval.

Claude Desktop can hold certain bootstrap-delivered values until the user approves them. These are values that point at local commands and credential files, change where a user signs in, or change where requests are sent. Examples include `inferenceCredentialHelper` and its related keys, `inferenceVertexCredentialsFile`, the AWS profile keys, the inference base URL keys, and connector or marketplace entries that name a local command or helper.

The prompt appears by default when `bootstrapUrl` came from a local configuration file or from user-scope registry policy. Lena's imported file falls in that group, so she should tell staff to expect the request.